**What does the message sequence look like for a tool that reports back later?**

*I have a working tool loop on the Claude Messages API. Walk me through which blocks go back and forth when one tool takes minutes.*

With async tools, the order is:

1. Claude requests the slow tool with a `tool_use` block.
2. Your application starts the job and replies with a `tool_result` block whose `status` is `"running"`.
3. The conversation continues. Claude can make other calls and reply to the user, and then it waits or ends its turn.
4. Once the tool produces its output, your application sends the outcome in another `tool_result` block for that same call.
5. Claude answers.

So the slow call gets one block saying work is under way and a later one carrying the outcome.